**My teammate's Claude Code `/status` says "GCP auth skipped", but mine, on Microsoft Foundry through the same gateway, has no such line. I assume my setup is broken?**

A missing row there isn't a fault in itself. Each cloud provider route through an LLM gateway (an organization's proxy to the model provider) lists its rows on the **Status** tab under that provider's names. Your teammate uses Google Cloud's Agent Platform, which shows `Vertex base URL` and `GCP auth skipped`.

Microsoft Foundry is the exception. Its auth skipped row appears only if you set `CLAUDE_CODE_SKIP_FOUNDRY_AUTH`, so a setup that uses `ANTHROPIC_FOUNDRY_API_KEY` without that variable won't have one. The row to worry about is the base URL, whose absence means the variable didn't reach the session. You may also see a `Proxy` row, which gives the proxy URL when traffic passes through a corporate proxy as well.